**My Managed Agents thread shows a `list_cost` amount of "131". Did I just spend $131?**

No, you spent $1.31. In Claude Managed Agents (beta header `managed-agents-2026-04-01`), the amount inside `usage.list_cost` is an integer written as a string, counted in minor units of USD, which means cents. Divide by 100 to get dollars. In Python, `Decimal` parses the string directly:

```python
from decimal import Decimal

def usd(money) -> str:
    return f"${Decimal(money.amount) / 100:.2f}"

print(usd(thread.usage.list_cost))  # amount "131" prints $1.31
```

Here `thread` is a session thread that you have retrieved. The same helper works on the `list_cost` of the session-level `usage` aggregate.